`rbac_group_id` and `user_id` carry differently prefixed values in the example response of the Claude API's List RBAC Group Members endpoint. The RBAC Group ID begins with `rbac_group_`, and the user ID begins with `user_`:

```json
"rbac_group_id": "rbac_group_012rppKaSVsmTo6NqRDXQXNF",
"user_id": "user_01WxYzAbCdEfGhJkMnPqRsTu"
```

Both fields are part of a member object in the `data` array. The endpoint is available to Claude Enterprise organizations only.